**Cases versus repeats: which buys more precision for the money in a Claude API eval, and do I have to decide now?**

Repeats, usually called reps, are the cheapest way to lower the noise floor (the half-width of the paired-difference 95% CI), and a paired design makes each rep go further. Adding cases is the next lever by cost. The two act on the same noise: for a pass-rate the floor is roughly `1/sqrt(n·R)`, with n cases and R reps. So yes, decide now. Budget cases and reps together at the time you size the set, instead of fixing the case count and treating reps as an afterthought.